Chloe wrote the launcher that starts Claude Code on her company's SSH hosts. It fetches a credential slowly and prints a JSON status line first. Since its rollout, `/resume` in Claude Desktop hasn't been bringing back sessions saved on those hosts.

Both habits can break the provider check. On Amazon Bedrock, Claude Desktop sends the launcher these arguments:

```
auth status --json
```

The launcher must answer within 33 seconds, or 15 seconds before Claude Desktop 7.37095.0. It answers by passing those arguments on, and it must print no `{` or `}` of its own to standard output. Claude Desktop runs this check three times: before it lists sessions, when the user selects one, and at the first message. Chloe removes the JSON line from standard output and brings the credential step within the limit.